# How the Claude API rejects a resuming request

Resumable Messages, a beta feature of Claude Platform, lets a later request pick up an unfinished turn by presenting a resumption token. When the API can't resume the turn, it answers with an error. It never falls back to starting the turn over. For 400 `invalid_request_error` responses, the cause is named in `error.details.error_code`, and the codes sort by which part of the request is at fault.

**The request around the token.** `resumption_request_changed` means that a field, a beta header, the user profile or a block departs from what the token allows, or that `max_tokens` is too low. Reordered keys can be enough to trigger it. The repair is to correct the request and reuse the same token.

**The token itself.** `resumption_token_invalid` covers a token that is malformed or that Anthropic didn't issue, and the remedy is to send the token unchanged. `resumption_token_unusable` covers expiry, a request outside the token's scope, or a token the API can't use. A scope problem is solved by resending from inside the scope. The other causes mean continuing without a token.

**The absent token.** `resumption_token_required` appears when a tokenless request has `messages` ending in a server tool call, a server tool result or an incomplete `thinking` block. It also appears on a message thread when a continue request from a paused response has empty `messages` and no token. Send the token, or continue without one if none exists.

The same code has a second cause with a different fix: the request holds a fallback credit token and no resumption token. Fallback credit tokens come from requests made without Resumable Messages, so that retry has to omit `resumption` as well.